**Q: I just added Coinversa Pulse to Claude and I'm honestly staring at a blank chat. What am I supposed to ask it?**

The plugin's Claude marketplace listing offers sample prompts that make a good start. Among them:

- "Are the best traders long or short Bitcoin right now?"
- "Where are the big liquidation clusters on ETH?"
- "What are top traders and whales doing on the S&P 500?"
- "Is gold crowded? Is open interest building into this move?"
- "Who are the most profitable traders this month?"

These span crypto, a stock index and a commodity, and they mix questions about positioning, liquidations, open interest and trader rankings. Coinversa Pulse answers them from Hyperliquid trading data.